**`BetaToolRunner.compactBeforeNextTurn()` (Anthropic TypeScript SDK)**

`compactBeforeNextTurn()` schedules a compaction of the conversation held by a `BetaToolRunner`, the beta helper that executes tools during a conversation with Claude. The compaction is set for the moment when the current turn has finished. Its argument is the same config that the `compaction` param of `messages.create()` accepts. Called with nothing, it uses `{ type: 'summarize' }`.

```ts
runner.compactBeforeNextTurn();
```